A developer is building a research assistant for a patent-search startup. After forty rounds of lookups, the conversation is stuffed with old search results, every request costs more, and the answers start drifting toward documents that stopped mattering an hour ago.

Context editing, a beta feature of the Claude API, addresses this. It selectively clears specific content from the conversation history as that history grows. Lower cost and staying within context limits are two of the benefits. The third is curation of what Claude receives: context is a finite resource with diminishing returns, and irrelevant content degrades model focus.

To use it, the developer sends the beta header `context-management-2025-06-27` and lists a strategy under `edits` in the `context_management` parameter. For stale search results, the matching strategy is tool result clearing, `clear_tool_uses_20250919`, which gives runtime control over what stays in the prompt.